**Inspecting a session's resources from a terminal or from code**

From a terminal, `ant beta:sessions:resources list` shows what is attached to a Claude Managed Agents session. PHP code gets the same list with `$client->beta->sessions->resources->list()`. Java and Rust chain method calls as `client.beta().sessions().resources().list()`, while Go and C# capitalize the names as `client.Beta.Sessions.Resources.List()`. Python, TypeScript and Ruby share `client.beta.sessions.resources.list()`. All five forms reach one HTTP endpoint of the beta API, `GET /v1/sessions/{session_id}/resources`.